There is no need to create three results when three passages come from the same URL. A guide's paragraphs on authentication, rate limits and error handling can travel to the Claude Messages API together, labeled once with the guide's address and name. Each paragraph becomes its own `{"type": "text", "text": "..."}` object, and the objects are listed one after another. The place that accepts such a list is the `content` array of a `search_result` block, whose `source` and `title` fields apply to all of the text blocks it contains.